**Why an allowed tool still reaches `canUseTool`**

If a Claude Agent SDK app allowed a tool and its calls keep arriving at the `canUseTool` callback, check what kind of call it is. It may be a network-path read by a file-reading tool, a recognized critical-path removal with `rm` or `rmdir`, or a `RemoteTrigger` call that creates, changes, or runs a cloud scheduled task. It may also be an `always_ask` custom tool, a connector tool the organization set to `ask`, an MCP tool marked `_meta["anthropic/requiresUserInteraction"]`, or `AskUserQuestion`. Under `dontAsk` mode most of these are denied with no callback. All of them lie beyond what any allow rule approves.